Misclassifying a worker is a real liability for a business. For that reason, if Claude cannot genuinely tell whether a new role should be employee or contractor, or exempt or non-exempt, it is instructed to state the uncertainty rather than guess, and to send the owner to an accountant or counsel. The instruction appears in the onboarding reference of the hiring-screener skill from Anthropic's Small Business plugin, which says of itself that it is not the place to make that decision.